**Q: We deleted an IdP connection for our Claude parent organization and now want to rebuild the rules that gave each group a role. Does the activity feed keep them?**

The deletion activity can list them. In the Claude Compliance API feed (`GET /v1/compliance/activities`), the `org_idp_connection_deleted` activity has an optional array, `role_mappings_removed`, holding the group-to-role mappings that were removed with the identity provider connection.

Each entry describes one mapping:

- `idp_group_name`: the name of the identity provider group that the mapping matched.
- `role`: the role that members of that group were given.
- `organization_uuid`: the UUID of the organization the mapping belonged to.

`organization_uuid` is not set on events recorded before the field existed, so older entries will lack it. The array itself is optional, so check that it is present before you loop over it.